Which key picks out the tool to switch off? Oren hit that question while setting up an agent that sorts maintenance tickets for an apartment-management company. He knew that he wanted one ability gone and had an empty object waiting in his request.

For Claude Managed Agents (beta header `managed-agents-2026-04-01`), per-tool settings live in the `configs` array of the `agent_toolset_20260401` toolset, the entry in an agent's `tools` array that supplies the built-in tools. Each object in that array identifies its tool through the `name` field, with values such as `bash`, `web_fetch` or `web_search`. Adding `"enabled": false` to the object switches that tool off.

```json
"configs": [
  { "name": "web_search", "enabled": false }
]
```

An object covers exactly one tool. If Oren also wants `bash` or `web_fetch` off, he appends another object of the same shape with the other name, then sends the agent definition to `POST /v1/agents`.